A seventh-grade science teacher follows a published program with its own way of running class discussions. She wants her adapted plan to sound like the program she already uses, and she wonders whether she must state which one it is.

The `k12-lesson-differentiation` skill in Claude for Teachers includes curriculum detection for Illustrative Mathematics and OpenSciEd. A curriculum counts as confirmed in either of two ways. The teacher can name it explicitly, or the lesson she uploads can reference it, in which case the upload is implicit confirmation.

She can therefore write that she teaches OpenSciEd, or upload a lesson that references OpenSciEd. Once the curriculum is confirmed, the skill tells Claude to use that curriculum's discourse language and structures in the teacher plan, following the skill's reference file for the subject.